**Q: We run on Microsoft 365. Am I right that Anthropic's small-business plugin counts it for both email and files? And what else is there on the customer and productivity side?**

Yes, Microsoft 365 appears in two categories of the plugin's connector-neutrality table: mail, beside Gmail, and files, beside Google Drive. The customer and productivity categories in `shared/connector-neutrality.md` are:

- **CRM:** HubSpot, Monday.com, Salesforce, Zoho CRM
- **Lead data and enrichment:** Apollo, Clay
- **Mail:** Gmail, Microsoft 365
- **Calendar:** Google Calendar
- **Files:** Google Drive, Microsoft 365
- **Support:** Zoho Desk

Connectors within a category are peers, meaning no skill ranks one above another. Calendar and support each list a single connector, and the calendar entry is Google Calendar.